**Q: What does "service account" mean in the Claude Console? Is it a shared login for a team?**

It's an identity for a program instead of a person. In a Claude Console organization, the kind used for building with the Claude API, service accounts exist alongside the human members.

Code acts as a service account in two cases. One is when it uses a service account key. The other is when it uses Workload Identity Federation. So if a backend service calls Claude through either method, its identity is the service account and not an individual member. The Workload Identity Federation page has a Service accounts section with more detail, and the Authentication page helps you choose how your code calls Claude.